**I want yellow for "temporary trouble" and red for "fatal" on my agent monitor. Which Managed Agents events map to those colors?**

Yellow maps cleanly, while red needs care. On the session stream of a Claude Managed Agents (beta) multiagent session, a thread (one agent's isolated event stream) that hits a retryable error produces `session.thread_status_rescheduled`, which means the thread is rescheduling. That is your yellow.

An unrecoverable error produces `session.thread_status_terminated`. The same event also goes out for reasons that are not errors, for example when a thread is archived, so painting every terminated thread red would mark ordinary cleanup as failure. Both events carry `session_thread_id` and `agent_name`, which tell you which row to recolor.